**When a learner departs from the README's path**

Some workshop participants get ahead of the written steps and suggest splitting the inventory agent differently. The test for such a proposal is the likely eval outcome, not agreement with the README, whose table is only one acceptable solution. A workable idea earns confirmation and help trying it, while an unworkable one earns an actual reason for its failure. Claude Code is given this guidance in `agent-decomposition/.claude/CLAUDE.md`, part of Anthropic's StockPilot workshop in anthropics/cwc-workshops.